**Q: I want to call the commerce-agents merchant agent from my own Python service through the Agent SDK. What does a turn look like, and what comes back?**

With `merchant_agent_sdk`, you build options and a toolset with `make_options`, open a `ClaudeSDKClient` from `claude_agent_sdk`, and await `run_turn`:

```python
from claude_agent_sdk import ClaudeSDKClient
from merchant_agent_sdk import make_options, run_turn

options, toolset = make_options(backend=MyMerchantBackend())
async with ClaudeSDKClient(options=options) as client:
    result = await run_turn(client, "Mark down the slow movers", toolset=toolset)
```

Here `MyMerchantBackend` stands for your own `MerchantBackend`; leave `backend` out and the mock is used. The result has `result.text`, the reply; `result.ui`, a list of `{"component": ..., "payload": ...}` items for you to render; and `result.tool_calls`, the tool names in the order they were called.